Suppose you wrote a script at `~/.claude/file-suggestion.sh` and want its output to appear as the suggestions when you type `@` and a partial path in the Claude Code prompt. Claude Code needs an object that names the script in `command` and sets `type` to its only value, `"command"`. That object belongs under the `fileSuggestion` key in your settings, and the script's paths show up after you save it.

```json
{"fileSuggestion": {"type": "command", "command": "~/.claude/file-suggestion.sh"}}
```